**Will Claude tell me how much Canva usage a campaign needs before it starts making designs?**

It is instructed to. The canva-creator skill in Anthropic's small-business plugin has Claude state a pre-flight budget, an estimate of designs and API calls, before generating anything. Its example message reads:

```
8 Canva rows × 3 candidates = 24 designs, ~120 API calls.
Proceed at default 3 candidates per row?
```

A candidate is one design option for a calendar row, and the default is 3 per row. The skill explains that without this budget the owner can hit Canva's quota mid-campaign, which shows up as `RATE_LIMIT_EXCEEDED`, with no clear recovery path and already-generated posts sitting unused.